It is four o'clock, the finalist expects a call tomorrow, and Nadia, a startup founder doing her own hiring, isn't sure how to phrase a request that covers the letter, the email, and something to show on screen.

Claude Cowork can produce all three from a single prompt. Nadia first puts the candidate summary, offer letter template, comp approval, and benefits one-pager in one folder and gives Claude access to it in the Claude desktop app. With that folder selected, she sends:

```
Put together the offer package for our finalist. Fill out the offer fields for my review, draft a warm email to the candidate that sets up the call, and build a short HTML presentation I can screenshare on the offer call covering the role, the numbers, and why we're excited about them.
```

The filled offer, email draft, and HTML deck are written back to her folder. No plugin is required for this prompt.